**Briefing for recruiting teams: the RocketReach connector for Claude**

*What it offers recruiters.* RocketReach's connector in the Claude marketplace includes candidate sourcing among its stated uses. A recruiter can look for candidates by five criteria: title, skills, experience, education and location. A request to Claude might pair a job title with a required skill and a city, then add an education criterion to narrow the result.

*When a list already exists.* Teams that hold partial records need not start from a fresh search. The connector can enrich an existing list, meaning it adds RocketReach data to entries the team already has. Four kinds of starting information are supported: LinkedIn URLs, names together with employers, email addresses, and NPI numbers.

*Which route to take.* Sourcing suits a role for which no names are yet known, since it begins from a description of the person wanted. Enrichment suits cases where the people are identified and the team wants more data about them.

*What is included.* The connector comes with nine tools. In the order RocketReach lists them, they are `account`, `check_person_status`, `company_lookup`, `company_search`, `person_lookup`, `person_search`, `ping`, `profile_company_lookup` and `email_verify`. The set has both search and lookup tools named for people (`person_search`, `person_lookup`) and for companies (`company_search`, `company_lookup`).